Claude Models on Google Cloud (Anthropic managed) was added as an inference provider in Claude Desktop v19.9903.0 (2026-12-10), for third-party (3P) deployments. To choose it, an administrator sets `inferenceProvider` to `anthropicGoogleCloud`. The companion keys are `inferenceAnthropicGoogleCloudProjectId` for the project ID and `inferenceAnthropicGoogleCloudWorkspaceId` for the workspace ID.